**Q: I'm new to all this. Before I ask Claude's CrowdSec skill for anything, I have to spell out my whole setup and pick the right procedure myself, don't I?**

Not according to its marketplace listing. The listing for the CrowdSec skill for Claude says that the skill automatically detects your environment, and the environments it covers are bare-metal/systemd, Docker and Kubernetes. It also says that the skill verifies you are running an up-to-date version of CrowdSec from the official repository. Choosing the procedure is handled as well: the listing states that the skill routes your requests to the right operational workflow. Your part is to describe what you need in natural language, such as "Check CrowdSec health and show me current metrics".